"Moving into a dorm in August, tiny room, $300 total." Messages like this reach a student housewares app every summer, and its keyword filters return either nothing or hundreds of items.

The shopping agent in Claude for commerce, an open-source blueprint to fork and adapt, is designed for such requests. It plans a coordinated set of items toward a goal, such as a trip, an event, or a room, and fits the plan to a budget. For a narrower need, say a quiet desk fan, it searches the catalog, compares the finalists, and produces a shortlist with a recommendation.

Results appear as UI components rendered in the conversation: products, comparisons, plans, order status, and the cart. To connect it, the developer implements the agent's backend interface over the store's catalog, cart, and related services.